**I'm building an edit form for our Claude Managed Agents deployments. What validation do name, description and environment need?**

For the beta Update Deployment endpoint, `POST /v1/deployments/{deployment_id}`, the rules differ by field. The human-readable `name` must be non-empty and can be up to 256 characters. The `environment_id`, which identifies the environment where sessions run, allows up to 128 characters. Neither of these two can be cleared, although both can be omitted to keep the current value.

The `description` accepts up to 2048 characters and is the only one of the three that can be removed: an empty string or null clears it. If a user leaves it untouched, omit it so that the existing text is preserved.